**Q: I'm reading through how Claude for Financial Advisors is built. Mechanically, how does alts-brief fan out its data reads?**

It dispatches one subagent call per platform, using `Agent(claude-for-financial-advisors:source-extract)`, with all the calls in a single message. Each runs in the foreground, with `run_in_background: false`, so that every result comes back inside the same turn.

There are five reads. iCapital, Addepar and CAIS supply the alternative-investments book (Step 1), while Orion Connect and Envestnet supply the liquid book (Step 2). Addepar serves both steps, so the liquid-book fields are added to its one read.